A team lead is estimating how much work it takes to move an in-house MCP client over HTTP to a newer protocol version, having heard that requests need extra routing information.

SEP-2243 (an MCP proposal for the Streamable HTTP transport, created 2026-02-04, now Final) requires existing clients and SDKs to include standard headers when using the MCP version that introduces them. `Mcp-Method` mirrors `method` on all requests and notifications. `Mcp-Name` mirrors `params.name` or `params.uri` on `tools/call`, `resources/read` and `prompts/get` requests. A call to a tool named `foo` carries:

```
Mcp-Method: tools/call
Mcp-Name: foo
```

This is a minor addition of one or two headers per message, alongside headers that clients already send, like `Mcp-Protocol-Version`. The lead should also read the current MCP specification and changelog, since the SEP leaves out changes made after finalization.